Still seeing `` `tool_result` blocks must come before other content `` after pulling text out into the previous `user` message is expected behavior in the Claude Messages API. The API merges consecutive `user` messages, so the text remains ahead of the late result, which is the `tool_result` that an async tool call receives after its running result (`status: "running"`). The edit changes where the text is stored but leaves the order that the API checks unchanged. To clear the 400 error, place the text after the results or drop it.